An observability engineer keeps a dashboard of Claude Code tool usage built from OpenTelemetry events. Some developers now let Claude script its tool calls in JavaScript, and he wants a panel that counts those calls apart from the rest.

The developers are using Code Mode, an experimental feature that needs Claude Code v2.1.329 or later when OpenTelemetry events and metrics are on. His backend receives `tool_decision` and `tool_result` events for calls made from the code, under each tool's usual name, such as `Bash`. The name therefore doesn't separate them, but the ID does: he filters on `tool_use_id` values that start with `repl_` or `toolu_cc_`. The `REPL` tool, which runs the code, has events of its own, and their IDs carry neither prefix.